**Been digging through platform.claude.com for the Claude Opus 5 system card and all I get is the system prompt. Wrong site?**

Yes, the two documents sit on different hosts. What you found, the Claude Opus 5 system prompt, is listed in the Claude Platform release notes on platform.claude.com: https://platform.claude.com/docs/en/release-notes/system-prompts/overview#claude-opus-5. It is the prompt the model uses on claude.ai and in the Claude apps.

For the system card, go to www.anthropic.com instead. Its address is https://www.anthropic.com/claude-opus-5-system-card, and it covers the safety evaluations and deployment decisions for Claude Opus 5. When bookmarking both, the release notes link gives you the prompt and the anthropic.com link gives you the card.